**How to verify several child organizations' transparency logs with one key**

The Access Transparency transparency log, in beta and available to eligible customers, is an append-only, signed record of the Access Transparency events for an organization. You read it through the Compliance API. A parent organization with several enrolled child organizations can check all of their logs by following these steps.

1. **Use the parent-organization key.** Separate keys per child are unnecessary. A parent-organization key reads the log of any enrolled child when the request passes the `organization_id` parameter for that child.

2. **List the children as separate targets.** No combined log covers the whole family. Every child has a log of its own, identified by its own origin string in the form `axt.anthropic.com/<organization UUID>`.

3. **Get the verifier.** Anthropic publishes `axt-verify` as open source at https://github.com/anthropics/axt-verify. The tool needs the key in `ANTHROPIC_COMPLIANCE_ACCESS_KEY` and exits with status `2` when that value is missing.

4. **Run one verification per child.** Three enrolled children mean three verifications. Give each its own `--state` file, which holds what earlier runs already verified.

5. **Keep saved checkpoints apart.** A checkpoint is a short signed statement that commits to every entry in a log so far. Each child has its own saved checkpoint, so write each child's `--save FILE` output to a different file and supply the matching one with `--from FILE` later.

The key is the shared item in this setup. Logs, origins, checkpoints and state all stay per child.